Priya administers AWS for a logistics firm whose staff run Claude Desktop on 3P against the company's AWS account. She has turned on in-app AWS sign-in and must now say which access each signed-in employee receives.

The managed-configuration key she needs is `inferenceBedrockSsoRoleName`, shown in the app as "AWS SSO role name". It is a string, available since version 1.6259.0, and it names the IAM Identity Center permission set that lets users run Claude in the account given by `inferenceBedrockSsoAccountId`.

What the permission set must allow depends on the provider:

- **Bedrock:** `bedrock:InvokeModel*`
- **Claude Platform on AWS:** `aws-external-anthropic:CreateInference`, `sts:GetWebIdentityToken` and `sts:TagGetWebIdentityToken`

Her firm uses Bedrock, so Priya grants `bedrock:InvokeModel*` and enters the permission set's name in the key. If a bootstrap server delivers the value instead of an MDM profile, users approve it first by default.